A runner started on demand in a Claude Code self-hosted environment, a Team and Enterprise public beta, doesn't register with the environment secret. It uses a signed work-order JWT, supplied either as the value of `SELF_HOSTED_RUNNER_ENVIRONMENT_SECRET` or in a file that `--environment-secret-file` points at. The `spawn-runner` hook has to place the token itself in the submitted workload, such as a Kubernetes Secret on the Job, and keep it out of logs. Forwarding only a path doesn't work, since the orchestrator removes the temp file once the hook exits. The hook reads that file's location from `CLAUDE_RUNNER_WORK_ORDER_FILE`.